**Q: I've always used the `vertex` extra for Claude on Google Cloud from Python. A teammate's setup script installs `google_cloud` instead. Is one just a new name for the other?**

They are two separate pip extras of the Anthropic Python SDK, for two separate offerings. The offering names differ in who manages them:

```bash
# Claude Models on Google Cloud (Google managed)
pip install "anthropic[vertex]"

# Claude Models on Google Cloud (Anthropic managed)
pip install "anthropic[google_cloud]"
```

So `vertex` goes with the Google managed offering, and `google_cloud` goes with the Anthropic managed one. Your teammate's script is correct if the project uses Claude Models on Google Cloud (Anthropic managed). Your usual extra is correct for Claude Models on Google Cloud (Google managed).